**When the chart of accounts has just one inventory account**

An organization on Tres Finance may track inventory by asset class (`by_asset` mode) while its chart of accounts offers nothing more specific than a generic account such as "Inventory Asset". Quietly sending every asset to that one catch-all is the wrong response. Claude is instead told to raise the gap with the user and to suggest adding dedicated inventory accounts for the significant assets. This guidance comes from the tres-erp-rule-suggestions skill in the TRES Finance plugin.